Image analysis in Claude Code covers diagrams, screenshots, mockups and other pictures, and one conversation can hold several images. Typical prompts include "Here's a screenshot of the error. What's causing it?", "This is our current database schema. How should we modify it for the new feature?", "Generate CSS to match this design mockup" and "What HTML structure would recreate this component?". Images are the better input when describing something in text would be unclear or cumbersome.